A physician informaticist would like Claude to fetch a test patient's chart straight from his hospital's sandbox records system, so that he doesn't have to copy notes over by hand.

The `fhir` skill in Anthropic's Claude for Healthcare plugin, listed for providers, does this. It connects to the FHIR R4 endpoint of an electronic health record (EHR) using SMART on FHIR and pulls a patient's chart and notes. The README at the root of the anthropics/healthcare repository names Epic, Oracle Health/Cerner, MEDITECH, athenahealth or any SMART-on-FHIR endpoint as servers it can reach. The FHIR connector ships read-only by default; its write tools need an explicit opt-in scope at login and should not be pointed at a production EHR. A sandbox suits the plugin's status, which is experimental and not validated for clinical use.